**I have ask rules for risky commands. In Claude Code auto mode, my `rm -rf` got blocked before I was ever asked. How do I run a delete I actually want?**

Ask rules that match on a command's content, such as `Bash(git push *)`, fall back to a permission prompt in auto mode. Recursive deletes have a wrinkle: in the main conversation of an interactive session, the classifier, which is the model reviewing actions for you, can block `rm -rf` or another recursive delete before the ask rule's prompt appears.

Running the delete then takes two approvals:

1. Allow it from the prompt that says auto mode blocked it.
2. When Claude retries the delete, approve it at the ask rule's prompt.